`MessageCreateParams.Builder` in the Claude API Java SDK accepts a `ThinkingConfigAdaptive` directly through an overload of `.thinking(...)`. Passing the built object selects adaptive thinking, where the model (Claude 4.6 or later) decides when and how much to think. The caller does not wrap the config in a union type by hand.

```java
import com.anthropic.models.messages.MessageCreateParams;
import com.anthropic.models.messages.ThinkingConfigAdaptive;

MessageCreateParams params = MessageCreateParams.builder()
    .model("claude-opus-5-6")
    .maxTokens(16000L)
    .thinking(ThinkingConfigAdaptive.builder().build())
    .addUserMessage("Plan a three-step database migration.")
    .build();
```